To follow an agent's turns and also the tools that run in a self-hosted sandbox, a team using Claude Managed Agents has to enable both forms of OpenTelemetry tracing. The turns come solely from API tracing, produced by the Claude API, and the sandbox tools come solely from SDK tracing, produced by the Anthropic SDK. Either form alone still captures Sessions API requests, so a one-sided setup can show those requests while lacking turns or sandbox tools.